**Q: How do I make an action URL for a user profile in TypeScript? I can't guess the property name.**

The property is `actionURLs`, with "URL" in capitals, and in the Anthropic TypeScript SDK it is nested under `client.userProfiles`. Call its `create` method with the ID of the user profile first and an object of request parameters second.

```
client.userProfiles.actionURLs.create(userProfileID, { ...params }) -> UserProfileActionURL
// POST /v1/user_profiles/{user_profile_id}/action_urls
```

The request is a POST to the profile's path followed by `/action_urls`, which is lowercase with an underscore, unlike the TypeScript property. What you get back is typed `UserProfileActionURL`.